# Design Note: Request Timeouts in an MCP SDK

This note covers timeout handling for an SDK or middleware layer built on the Model Context Protocol (MCP) specification, version 2026-07-28.

**Every outgoing request gets a timeout.** The specification says implementations SHOULD establish timeouts for all sent requests. Two failures motivate the rule: connections that hang, and resources that run out. If neither a success nor an error response arrives in time, the sender SHOULD cancel and stop waiting. The expiry path has two branches. Over Streamable HTTP it closes the request's response stream, which counts as cancellation. Over stdio it sends `notifications/cancelled` with the request ID.

**Callers can set the value per request.** SDKs and other middleware SHOULD let timeouts be configured on a per-request basis. A single value fixed for all requests does not meet that recommendation, so the design lets the caller supply a timeout with each individual request.

**Progress may reset the clock.** A progress notification that corresponds to a request implies that work is really happening. Implementations MAY restart that request's timeout clock on receiving one. This behavior is permitted, not required.

**A ceiling applies regardless.** Resetting has a weakness: a peer that keeps sending progress notifications could hold a request open indefinitely. Implementations SHOULD therefore always enforce a maximum timeout that progress notifications do not affect, limiting the impact of a misbehaving client or server.

The design tracks two clocks for each request, one that progress may reset and one maximum that it never resets. Expiry of either one triggers the transport's cancellation path.